`api_key_id` is the path parameter of the Claude API's beta Update API Key endpoint, `POST /v1/organizations/api_keys/{api_key_id}`. It is a string holding the ID of the API key, and it tells the endpoint which key to change. The example response shows an ID of the form `apikey_01BcDeFgHjKmNpQrStUvWxYz`. With that value the request URL becomes:

```
https://api.anthropic.com/v1/organizations/api_keys/apikey_01BcDeFgHjKmNpQrStUvWxYz
```